Screening an invention against a company's own filing strategy and budget requires knowing what those are, and in Anthropic's claude-for-legal repository they live in a practice profile stored at `~/.claude/plugins/config/claude-for-legal/ip-legal/CLAUDE.md`. An absent profile, or one with unfilled placeholders, is a stopping condition: the next step is `/ip-legal:cold-start-interview` rather than a review of the disclosure. This rule, that the profile is read before the invention disclosure, belongs to the `/ip-legal:invention-intake` skill in the ip-legal plugin.